**Q: Manual mode, Claude tab, Claude Desktop on 3P with Foundry. What goes to the provider about the session?**

From Claude Desktop 19.39161.1 on, every request of a **Manual** mode session in the Claude tab carries a description of the session to your inference provider, which in this deployment is Microsoft Foundry. The description holds details such as folder paths and a user name. These are the sessions that ask the provider to review Claude's shell commands and the sub-agents that Claude starts, and they include scheduled task runs and chats with advanced file analysis on. Setting `autoModeEnabled` to `false` doesn't stop the review, and no other Claude Desktop setting does.